Status codes 400 and 404 point to different mistakes on the Security posture endpoint of Claude Platform's Compliance API, which returns an organization's evaluated security controls. A 400 follows from either of two request faults: the `anthropic-version` header is absent, or the URL carries a query parameter, whatever its name. A 404 concerns the path. It comes back when `organization_id` is anything other than the `uuid` of a linked organization, as returned by List organizations.